**Q: Our identity provider deprovisions people through SCIM. When a smart reports delegate leaves, is there anything to do on the Claude side, or does offboarding handle it?**

There is one step, and the order matters. Anyone removed from a Claude Enterprise organization can no longer run smart reports, and their saved scope (the groups, departments, or cost centers they were allowed to report on) is usually removed at the same time. When your identity provider removes users through SCIM, remove the person in **Manage access** first: go to **Analytics > Smart reports**, click **Manage access**, and click "✕" on their row. That prevents their old scope from being kept if they're added back to the organization later.